**Briefing for an engineering manager: control and cost in Cosmos by Harness**

Cosmos by Harness is a software factory platform whose agents are powered by Claude. The answers below reflect what its Claude Marketplace listing states about oversight and billing.

**Who sets the limits on the agents?**
The customer does. Under the heading "Human in the loop", the listing gives the customer three decisions: what agents may change, which checks must pass, and where a person approves.

**What rules apply when code goes to production?**
The customer's existing ones. In the "Pull request to production" capability, a pull request that has been reviewed is ready for Harness agents to test, secure and deploy, and that work happens under the policies, checks and approvals already in place at the customer.

**Can Anthropic bill the Claude usage?**
Yes, through linked billing, which is in beta. A Claude Platform organization can be linked in Cosmos by Harness if Anthropic bills that organization directly. After linking, the bill for Claude usage in Cosmos by Harness comes from Anthropic.

**What payment options come with linked billing?**
There are two: an existing Anthropic commitment, or pay as you go. Some credits can't be used, so a manager should not assume that every credit applies.

**Does linking cover the product's own fees?**
It does not. If Cosmos by Harness charges a subscription, that subscription is billed separately from the Claude usage that Anthropic bills.